# Find the errors: a secret store block before restart

This draft is meant to move a self-hosted Claude Managed Agents server's vault credentials into HashiCorp Vault. It contains five mistakes.

```yaml
secret_store:
  type: vault
  prefix: agents/
  region: us-east-1
  address: http://vault.internal.example
  mount: kv
  token_file: /run/vault/token
  approle:
    role_id: example-role-id
```

1. **The type is not a valid value.** `secret_store.type` accepts `aws_secrets_manager`, `gcp_secret_manager`, `azure_key_vault` or `hashicorp_vault`. Removing the setting would leave vault credentials in the database.
2. **`region` belongs to AWS.** It is required for `aws_secrets_manager` and applies nowhere else. Likewise, `project` (a Google Cloud project ID) serves only `gcp_secret_manager`, and `vault_url`, such as `https://my-vault.vault.azure.net`, serves only `azure_key_vault`.
3. **The address needs `https://`.**
4. **Two login methods are set.** Vault takes exactly one of `token_file`, `kubernetes` or `approle`. A `token_file` suits a setup in which a process such as Vault Agent keeps the token current.
5. **The AppRole block is incomplete.** It requires `secret_id_file`, a file with the role's `secret_id`, alongside `role_id`. Its `mount_path` may stay at `approle`.

`mount: kv` is acceptable, since it overrides `secret` as the path of the KV version 2 engine. The optional `namespace` (for Vault Enterprise) and `ca_cert_file` (a PEM file with the authority that signed Vault's certificate) may be absent.

This server runs on Kubernetes, so the corrected block uses the third method:

```yaml
secret_store:
  type: hashicorp_vault
  prefix: agents/
  address: https://vault.internal.example
  mount: kv
  kubernetes:
    role: agents-server
```

The Vault role `agents-server` should be bound to the server's service account. The omitted fields keep their defaults: `mount_path` is `kubernetes`, and `service_account_token_file`, the token presented at each login, is `/var/run/secrets/kubernetes.io/serviceaccount/token`.